A Claude API call from TypeScript can fail in several recognizable ways, and the `@anthropic-ai/sdk` package has a class for each of these. An invalid API key shows up as `Anthropic.AuthenticationError`. Being rate limited, where the right response is to try again later, arrives as `Anthropic.RateLimitError`. A bad request is reported as `Anthropic.BadRequestError`. For handling API failures in general, without naming a specific kind, the class to test is `Anthropic.APIError`.